A contractor has been hired by a language school to build a Windows classroom app that shows a Zoom meeting in the school's own layout. Before estimating the job, she wants to know what basic routes exist.

The Zoom Meeting SDK (Windows) skill, part of the partner-built Zoom plugin in the anthropics/knowledge-work-plugins repository, describes two fundamentally different ways to build a custom meeting UI. In the SDK-rendered approach, built on `ICustomizedVideoContainer`, the SDK draws the video into her window and she arranges the layout. In the self-rendered approach, built on `IZoomSDKRenderer` with raw data, she receives raw frames for each participant and draws them herself.

The difference between them is who renders the video. Both require Custom UI mode, so whichever she picks, the app has to be initialized with this flag:

```
ENABLE_CUSTOMIZED_UI_FLAG
```